**Q: Need a one-shot answer from Claude Code that quits afterward. Also want to feed it a log file. How?**

Use the `-p` flag. `claude -p "query"` sends the query through the SDK and then exits, so you are not left in an interactive session:

```bash
claude -p "explain this function"
```

For the log file, pipe its contents into the same command. Claude Code processes the piped content together with your prompt:

```bash
cat logs.txt | claude -p "explain"
```

Without `-p`, a command such as `claude "explain this function"` starts an interactive session with that text as the opening prompt. The flag is what gives you the query-then-exit behavior.